**Q: I'm writing the server side of a Claude Tag custom gateway. My understanding is that Anthropic calls our endpoint itself and the credential arrives as an ordinary bearer token. Is that correct?**

Yes, that is how it works. In a Claude Tag custom gateway connection, Anthropic calls the endpoint your organization registered directly. Every request carries a Claude Tag identity token, sent as a bearer token in the `Authorization` header. Your gateway reads the token from that header and has to validate it before acting on the request. In the unmaintained reference code at `anthropics/claude-tag-wif-gateway-sample`, bearer extraction lives in `gateway/auth.py`, alongside the accepted issuer list and the token verification checks.